**Q: I set all three retention keys to 3650 for a group under legal hold. Does that mean those users can't lose sessions anymore?**

No. In Claude Desktop on third-party (3P), setting `chatSessionRetentionDays`, `taskSessionRetentionDays`, and `codeSessionRetentionDays` to `3650` changes when the app automatically deletes idle sessions. It doesn't stop deletions by the users themselves.

Those users can still delete their own sessions, for example from the sidebar. They can also open the **Storage** window, which shows how much disk space Claude uses on the device. There they can delete inactive chats and tasks, and they can remove the Git worktrees of Code sessions, including uncommitted changes and files that Git ignores. Deletions in the **Storage** window can't be undone, and no configuration key hides that window.